**Why a difference of two scores can mislead**

Grading the old version's reply and the new version's reply independently, then taking the difference, depends on the judge placing each reply well on an absolute scale. Model judges are weaker at that task than at choosing between two replies set side by side. So when the definition of quality for a Claude app is fuzzy, showing the judge the input with both candidates, without revealing which system wrote which, tends to give a more accurate result. This method is called pairwise blind comparison, and giving it a short rubric is optional.